**Object (principal) ID** is the Azure portal's label for the GUID that an Anthropic federation rule matches when a managed identity federates with the Claude API. Look for it on the resource's **Identity** page. For a user-assigned identity, open the managed identity resource and read it from the **Overview** page. In Microsoft Entra ID a managed identity exists only as a service principal and has no app registration.